# Refactoring in three commits: taking the API key out of Java code

A prototype built on the Anthropic Java SDK often starts with its Claude API key typed into the program. These three commits move the key out in stages.

**Commit 1: the starting point.** Configuration is fully manual. The code opens a builder, hands it the key and builds the client:

```java
AnthropicClient client = AnthropicOkHttpClient.builder()
    .apiKey("my-anthropic-api-key")
    .build();
```

**Commit 2: let the environment in.** The builder has a `fromEnv()` method of its own. Adding it to the chain loads settings from system properties or environment variables, while the key is still supplied in code:

```java
AnthropicClient client = AnthropicOkHttpClient.builder()
    .fromEnv()
    .apiKey("my-anthropic-api-key")
    .build();
```

At this stage a setting such as the base URL can arrive through `ANTHROPIC_BASE_URL` or the `anthropic.baseUrl` system property.

**Commit 3: drop the literal.** Once the key is supplied from outside, the builder chain shrinks to one static call that returns an `AnthropicClient`, and no credential remains in the program text:

```java
AnthropicClient client = AnthropicOkHttpClient.fromEnv();
```

The key now comes from `ANTHROPIC_API_KEY` or `anthropic.apiKey`. Prefer the environment variable to a `-D` flag, since other users of the same computer might be able to read the command line.

All three versions import `com.anthropic.client.AnthropicClient` and `com.anthropic.client.okhttp.AnthropicOkHttpClient`.

**One check applies to every commit.** Find out what kind of key the application holds. A personal key or a service account key that is scoped to the organization needs a workspace named alongside it: requests carry the workspace ID in the `anthropic-workspace-id` header. Moving such a key from code to the environment does not remove that step.